**Reference: Classifying and Describing an Event in `matter-update`**

The `matter-update` skill belongs to the litigation-legal plugin in anthropics/claude-for-legal, and it records developments on a litigation matter. Each update begins with an event type. The skill has Claude offer seven categories, and a freeform type is allowed if none of them fits.

| Event type | What it covers |
|---|---|
| Procedural | A motion filed or received, an order issued, a hearing held, a deadline set |
| Discovery | A production made or received, depositions taken, a subpoena served |
| Substantive | New facts, a key document surfacing, a ruling on the merits |
| Strategy | A posture shift, a settlement offer made or received, an authority update |
| Risk re-assessment | A change in severity or likelihood |
| Stakeholder | A new person looped in, a change of outside counsel |
| Administrative | An engagement letter executed, a budget adjusted, a hold refreshed |

Some neighbouring events fall under different headings. An order being issued is listed as Procedural, while a ruling on the merits is listed as Substantive. A change of outside counsel is a Stakeholder event, and the execution of an engagement letter is an Administrative one.

Once the type is chosen, the update needs a date and a summary. The date defaults to today, and the skill tells Claude to accept an override, for instance when the user is capturing something that happened last week. The summary is a narrative of one paragraph that says what happened, what it means and whether there is any immediate implication.